**Q: Terminal access to Airflow in the Data Engineering plugin?**

Use `af`. It is a command-line tool integrated into the Data Engineering plugin from the Claude plugin marketplace, and it lets you interact with Apache Airflow instances from your terminal. Four jobs are named for it: listing DAGs (Airflow's pipeline definitions), triggering runs, diagnosing failures, and managing connections. If a pipeline breaks, for example, diagnosing that failure is one of the things `af` is there to do.